`agentId` and `ceiling` are two additions that Claude Code 2.1.290 made around `tool.check`, the plugin hook event for permission checks on tools. With `agentId` on the event, a hook can tell a subagent's permission check from one that belongs to the main session. The second addition, `ceiling`, appears on both the question and the verdict that a mod's `tool.check` hook reads, and it names the approval an organization requires for a tool.